A disk replacement wiped the folder that a food delivery startup's Claude Enterprise MCP tunnel used on Docker Compose. Docker now reports `bind source path does not exist`, and the tunnel's server certificate needs renewing too.

Two things come before the renewal. Docker can print that message when all of `data/` was lost, and in that case the first job is to create the data directory again. This step is specific to Docker Compose.

The other prerequisite concerns setup, where the setup component issues the certificate. If the last setup run failed, the developer runs setup again before renewing, on Helm or Docker Compose. With both settled, the renewal runs from the deployment directory on the first host:

```bash
docker compose run --rm -T setup renew-cert --output=dir:/data --renew-before=720h
```